The month-end-prep skill in Anthropic's small-business plugin flags problem transactions with each ledger's own "needs attention" signal. For QuickBooks, the signal is uncategorized lines, meaning those marked "Uncategorized," left blank or marked "Ask My Accountant," together with the Needs Review flag. For Xero, it is bank lines still unreconciled at month end. For Zoho Books, it is the `uncategorized_transactions` count on each bank account.